**`similarities` and `retrieved_id` in a Voyage AI search script**

`similarities` holds one score per document, and `retrieved_id` is the index of the best match. In this Python and NumPy code, `documents` is the corpus, `doc_embds` is its list of Voyage AI embedding vectors and `query_embd` is the query's vector:

```python
import numpy as np

similarities = np.dot(doc_embds, query_embd)
retrieved_id = np.argmax(similarities)
print(documents[retrieved_id])
```

The dot product is a valid score because Voyage AI embeddings are normalized to length 1, which makes it equal to cosine similarity.